**Claude Tag in threads it has joined**

Claude Tag keeps following a thread once it has joined. From then on, every reply posted in that thread reaches Claude without another @-mention, so a follow-up question can be written as a plain reply. The exception is a quieted thread. Quieting is the control that turns Claude's unprompted replies off for one thread, and after it is applied Claude no longer responds there to untagged replies.